A `summarize` tool description that remains vague, a judge that could be switched to `claude-sonnet-5-6`, an `effort=medium` setting that showed promise on latency although the prompt was never re-tuned for it: these are examples of levers still available after an eval hill-climb on a Claude-powered app. Ideas that appeared to require more change than the target permitted belong beside them. A `/claude-api hillclimb` report lists them proactively under "What you'd try next".